To test an airline crew-scheduling company's Claude reporting job offline, a developer is building a fake server and needs it to imitate the "you are sending too much" reply faithfully.

When traffic passes the Claude Compliance API's shared limit of 600 requests per minute per parent organization, the refusal is HTTP 429 Too Many Requests, and `error.type` is `rate_limit_error`. The stub can return this body:

```json
{
  "error": {
    "type": "rate_limit_error",
    "message": "Compliance API rate limit of 600 requests per minute per parent organization has been exceeded. Retry after the time indicated by the retry-after header. Quote the request-id response header when contacting Anthropic support."
  }
}
```

Tests should assert on the status code and the type, since message text might be reworded. If the load estimate shows that the job really needs more than 600 requests per minute, the company should ask its Anthropic representative for a higher limit.